Follow-up prompts extend an interactive learning tool after Claude has built it, within the same conversation. One can request a quiz mode that tracks accuracy and shows which body systems give you trouble. Another can expand the detail, such as more systems or a more detailed brain view. A third can ask for companion materials from the same data: a printable PDF study guide and importable Anki-compatible flashcards, with terminology kept consistent with the app.